When planning network rules for self-hosted Claude Managed Agents, permit a direct path from the server to your Git host. Clones and pushes made by agents pass through the server, which then reaches the host without going through a proxy set in `HTTPS_PROXY`. A proxy configured that way therefore can't stand in for the direct connection.